**Two ways to remove a Phished recipient from Claude**

A user who needs to take a recipient out of their Phished tenant while working in Claude has two tools to choose from. One is named `delete-recipient`, and the other, `delete-recipient-by-email`, carries "by-email" in its name. The pair belongs to the Phished connector, a Claude Marketplace listing that connects Claude directly to the user's Phished tenant so it can be controlled from Claude.